A language-learning app streams replies and prints a small label with the answering model's name, taken from the stream's `message_start` event. Testers notice that the label sometimes shows the requested model even though a backup model finished the reply.

The app uses server-side fallback, the Claude API beta (header `server-side-fallback-2026-07-01`) that hands a refused request to another model. A fallback can happen partway through a stream. By that point `message_start` has already been sent, naming the model that the request asked for.

The reliable place to look is the `fallback` block. The app should take the last `fallback` block in the stream and read its `to.model` value, then update the label with that name.